**What belongs in a recurring housekeeping job built on the Claude Admin API?**

Cover people, workspaces and keys:

- **Members:** audit roles and permissions regularly.
- **Invites:** delete pending ones you no longer need.
- **Workspaces:** archive those that are unused.
- **API keys:** monitor usage, audit each key's `expires_at`, and rotate keys periodically.
- **Naming:** give workspaces and API keys meaningful names and descriptions.

The `expires_at` field says when a key expires and is `null` for a key with no expiration. This Python SDK loop prints it for active keys:

```python
import anthropic

client = anthropic.Anthropic()

for api_key in client.organization.api_keys.list(limit=10, status="active"):
    print(f"{api_key.name}: {api_key.expires_at}")
```

Rotation can't be fully scripted here, because new keys are created in the Claude Console. The Admin API only reads, renames and changes the status of existing keys.